**Q: Steps to enable 30-day retention on one Workspace in a zero data retention org?**

You need to be an Admin, Owner, or Primary Owner of the Claude API organization, and the Workspace can't be the default one. Then:

1. Log in to the Claude Console.
2. Open the **Data retention** page at platform.claude.com/settings/privacy.
3. Choose the Workspace from the dropdown menu at the top of the page. The same menu also lists the organization.
4. Select "Standard data retention (30-day retention)" and click "Save."
5. Review and accept the terms in the confirmation dialog, which acknowledge that Section F of the Service Specific Terms applies to the Workspace.

Clicking "Save" alone isn't enough. Data retention turns on for the Workspace only after you accept the terms.